A maintainer is upgrading NVIDIA OpenShell under his team's copy of the openshell-policy reference from Anthropic's claude-quickstarts repository. He wants to know whether a setting that the newer version adds could slip past the check that keeps each sandbox's policy inside its signed ceiling.

It depends on the vendored proto. The module `convert.py` handles every field of OpenShell 0.1.2's endpoint message by name. If a newer gateway sends a message with a field that the vendored proto does not define, `convert.py` refuses the message.

Regenerating the client changes that. A field that arrives with a regenerated client is still dropped before the proof, because the module handles only the fields it names. The reference's ARCHITECTURE.md therefore tells maintainers to re-read `convert.py` whenever they update `third_party/openshell/proto`, and that review belongs in his upgrade.